A rightsholder who has reported a Claude user for copyright infringement and wonders what comes next can expect, where possible, to hear from Anthropic. An acknowledgment of receipt, a review of the notice and word of the decision make up the process after filing. The message that conveys the outcome is the decision notice, and it also explains the review options available to a filer who disagrees.